**Q: What should a security review look at when a team adopts the Claude SDK tool runner?**

Start with the fact that execution is automatic. The tool runner (beta) is the SDK helper that loops over Claude's tool requests, and it calls your tool function whenever Claude asks for it. Any function you register can therefore run on Claude's request alone.

List the tools that have side effects, such as sending emails, modifying databases or making financial transactions. For each one, check two things: that the inputs are validated, and that destructive operations wait for human approval. The recommended place for approval is a manual agentic loop, with the check inline before the function is called. A team already on the runner needs the gating method for its SDK language, because the method differs between SDKs.